`EnvironmentWorker` and the `ant` CLI worker are both prebuilt workers for self-hosted sandboxes in Claude Managed Agents (beta), but they differ on custom tools, which are tools that your own code runs. The `ant` CLI worker provides no means of registering an implementation for one. `EnvironmentWorker`, the SDK worker, does accept implementations, so it is the prebuilt worker required for this job. It ships in three SDKs only: Python, TypeScript and Go.